**The `shell` field on a command hook**

`"shell": "powershell"` on an individual Claude Code command hook makes that hook run in PowerShell:

```json
"shell": "powershell"
```

The field doesn't depend on the PowerShell tool, which is the built-in tool Claude uses to run PowerShell commands. Hooks spawn PowerShell directly, so the setting takes effect whatever the state of `CLAUDE_CODE_USE_POWERSHELL_TOOL`, the variable that turns that tool on or off.